When a PHP tool computes a number or builds an array for Claude, that value is encoded as a string before it goes back through the Claude API's tool runner (beta), which executes tool calls automatically. A cast such as `(string) ($input['a'] + $input['b'])` handles a number, and `json_encode([...])` handles an array. The conversion takes place in the closure that the PHP SDK's `BetaRunnableTool` receives as `run`, which can take Claude's parameters as an `array $input`. Here `$definition` holds the tool's name, description and input schema.

```php
$calculateSum = new BetaRunnableTool(
    definition: $definition,
    run: fn (array $input): string => (string) ($input['a'] + $input['b']),
);
```